**Tracking down the sandbox that serves a session**

To find where a self-hosted Claude Managed Agents session runs its code, filter by label according to your deployment. With Docker Compose, filter containers on `label=cma-server.session=<session ID>`. With Kubernetes, query the `cma` namespace using `anthropic.com/session-id=<session ID>`, against `sandboxes` if the cluster is GKE and `sandboxclaims` if it isn't. To list the sandbox pods, the selector is `anthropic.com/role=sandbox`. No match for a session means that the ID and the Docker host or namespace need a second look.